**How does the Python tool runner know what arguments my Claude tool takes if I never give it an `input_schema`?**

It reads them from the function signature. In a hand-written loop, a tool is a dict with `name`, `description` and `input_schema`. For the tool runner (`client.beta.messages.tool_runner()`, in the SDK's `beta` namespace), a tool is an ordinary function. The `@beta_tool` decorator, imported with `from anthropic import beta_tool`, makes the function runnable and derives the input schema from its signature.

```python
import json

from anthropic import beta_tool


@beta_tool
def list_calendar_events(date: str) -> str:
    """List all calendar events on a given date.

    Args:
        date: Date in YYYY-MM-DD format.
    """
    return json.dumps(
        {"events": [{"title": "Existing meeting", "start": "14:00", "end": "15:00"}]}
    )
```

The decorated function itself goes into the request, as in `tools=[list_calendar_events]`.